**The `target` field of a Plugin installation setting**

`target` says whose setting a Plugin installation setting is in the Claude API's Plugins API, which is for Claude Enterprise organizations only. It takes one of two shapes. With `type` set to `organization`, it means every member of the organization, and the record is the Plugin's own organization-wide setting. With `type` set to `rbac_group`, it also carries `rbac_group_id`, the RBAC Group's ID, and the record is that one group's own setting.

```json
{"type": "organization"}
```